**Three endpoint types, and I have to recommend one to my team by Friday. What's the rule of thumb for Claude on Google's Agent Platform?**

Decide by weighing availability against data residency, meaning where requests are allowed to go. Claude Models on Google Cloud (Google managed) offers these options:

- **Global** (`"global"`, recommended) fits when you want maximum availability and data residency is flexible.
- **Multi-region** (`"us"` or `"eu"`) fits when you need data residency within a broad geography and higher availability than a single region gives.
- **Regional** (for example, `"us-east5"`) fits when you need single-region data residency or must meet strict compliance mandates.

Your model choice can rule out the last option. Regional endpoints serve only Claude Sonnet 4.6 and earlier models, so a newer model needs a global or multi-region endpoint.